**Self-test: Files API calls for Claude Managed Agents (REST and TypeScript SDK)**

Try each exercise before reading its answer. All SDK methods belong to the beta namespace `client.beta.files`.

**Exercise 1.** A CSV file needs to be available as a resource for an upcoming session. What comes first?

*Answer:* Upload it. The request is `POST /v1/files`, written in the SDK as `client.beta.files.upload({ file })`.

**Exercise 2.** Two developers call List. One sees everything uploaded to the account, and the other sees only the files that a particular session wrote. What differs between their requests?

*Answer:* The second developer set `scope_id`. That filter restricts the results to files the session wrote to `/mnt/session/outputs/`; an unfiltered List covers all files uploaded to the account.

**Exercise 3.** Write the session-scoped listing in both forms.

*Answer:* The HTTP form is `GET /v1/files?scope_id=...`. The SDK form names the Managed Agents beta on the call:

```ts
const outputs = await client.beta.files.list({
  scope_id,
  betas: ["managed-agents-2026-04-01"],
});
```

**Exercise 4.** A script holds a file ID and wants information about the file without fetching its contents. Which call applies?

*Answer:* `client.beta.files.retrieveMetadata(id)`, which corresponds to `GET /v1/files/{id}`.

**Exercise 5.** The CSV file from the first exercise is no longer wanted. How is it removed?

*Answer:* Send `DELETE /v1/files/{id}`, or call `client.beta.files.delete(id)`.

**Exercise 6.** Which two operations share exactly the same path?

*Answer:* Metadata retrieval and deletion both address `/v1/files/{id}`. The HTTP method, `GET` or `DELETE`, is what separates them.